**How the Unity Video SDK token should be produced**

A short lifetime and generation on the backend are the two properties that the Zoom Plugin's Unity reference asks of the token used by a Unity app on the Zoom Video SDK. The partner-built plugin for Claude, found in the GitHub repository anthropics/knowledge-work-plugins, treats this token as a value that exists only at runtime and names it `VIDEO_SDK_TOKEN`.